Overdue compliance gaps lead the digest in Anthropic's regulatory-legal plugin, which also reports how many gaps there are and how old the oldest open one is. The same component checks due dates for reminders and delivers pending Slack notifications, subject to the gap-surfacer skill's per-send confirmation: the user sees a preview and must say yes. That component is the reg-change-monitor agent, found with the plugin in the claude-for-legal GitHub repository.